**Choosing among the three tools in Apollo GraphOS Tools**

Apollo GraphOS Tools, which appears in the Claude marketplace as the plugin "GraphOS MCP Tools", offers AI coding agents exactly three tools: `ApolloDocsSearch`, `ApolloDocsRead` and `ApolloConnectorsSpec`. The right choice depends on what the agent needs from Apollo's material.

| The agent needs to | Tool | Identifier |
|---|---|---|
| Find relevant guides, examples or best practices | Docs Search | `ApolloDocsSearch` |
| Get the whole content of one documentation page | Docs Read | `ApolloDocsRead` |
| Create or modify a REST-to-GraphQL integration | Connectors Spec | `ApolloConnectorsSpec` |

**When the relevant material has yet to be found,** Docs Search fits. It queries across Apollo's documentation and covers GraphQL, GraphOS, schema design and deployment.

**When a particular page has to be read in full,** Docs Read fits. It retrieves the complete Markdown content of any page in Apollo's documentation. The marketplace listing gives the reason for this tool: with the full page, agents can provide complete, detailed guidance.

**When the job is an integration between REST and GraphQL,** Connectors Spec fits. It gives the agent the official Apollo Connectors specification, which serves both for creating a new REST-to-GraphQL integration and for modifying one that already exists.

Docs Search and Docs Read both concern the documentation but do different jobs, since one locates material across many pages and the other returns a page's full text. Connectors Spec stands apart from both because what it provides is the specification.